"Due to unexpected capacity constraints, Claude is unable to respond to your message. Please try again soon." is the message Claude may show in a chat when its infrastructure is experiencing high demand system-wide. A capacity constraint is not an outage: the system is functioning normally while managing heavy demand across all users. The condition is temporary, and the recommended response is to try again in a few minutes.